**Q: We configure Claude Desktop only with a local file that a script copies to each machine, and we left `coworkEgressAllowedHosts` unset. Do shell commands in the Code tab have network access?**

**A:** They can. In third-party (3P) deployments, Claude Desktop v4.16336.0 (2026-11-03) changed the Code tab on devices whose only configuration is a local file, even one copied by a script. With `coworkEgressAllowedHosts` unset and `blockReadsOutsideWorkingDirectories` off, shell commands can reach the network. Unset and empty are different cases: an empty `coworkEgressAllowedHosts` list still blocks shell commands from the network where Claude Code's sandbox runs.